`skill.md` and `SKILL.md` are file names that must never be added to the OpenShell quickstart directory for Claude Managed Agents, `managed-agents/self-hosted-sandboxes/openshell` in anthropics/claude-quickstarts. The command `ant apply .` walks the directory it is given. With such a file present, it would take the whole directory for one skill resource and stop finding the quickstart's agent and environment.